**Briefing: the Circle Skills plugin**

Circle Skills is a plugin listed in the Claude marketplace on claude.com. It is aimed at developers who build applications around stablecoins, and its listing opens with the line "Ship stablecoin apps faster." USDC is the stablecoin that the listing names throughout.

**What the listing promises.** The plugin is described as a set of best-practice skills for four areas: USDC payments, cross-chain transfers, wallets and smart contracts. Alongside the skills, the listing names Circle's MCP server, which it says provides real-time SDK and documentation guidance.

**The connection.** One included item is a connection named "Circle", and it connects to api.circle.com.

**The skills.** Each skill has a short name and a description of what it does or when to use it. The listed skills include these six:

- accept-agent-payments
- agent-wallet-policy
- bridge-stablecoin
- fund-agent-wallet
- pay-via-agent-wallet
- recover-eco-funds

**A closer look at one skill.** Of those six, bridge-stablecoin is the one whose subject is bridging USDC, which matches the cross-chain transfers that the listing mentions. It builds USDC bridging that runs either in a browser or on a server. A developer has two toolsets to choose between: Circle App Kit, or standalone Bridge Kit and CCTP. The skill supports browser wallets for both EVM and Solana, it supports private-key adapters and Circle Wallets adapters, and it covers bridge events.